**Q: I upgraded my stdio MCP server to support revision 2026-07-28, but Claude Code keeps using the old handshake. I thought it asked on every connection?**

It doesn't always ask. With `MCP_PROTOCOL_NEGOTIATION` unset, Claude Code's v2 client runtime can skip asking a stdio server about Model Context Protocol (MCP) revision 2026-07-28 for 7 days. One trigger is the server exiting when it was asked.

For an upgraded stdio server that still connects on the earlier handshake, set the variable to `auto`:

```bash
MCP_PROTOCOL_NEGOTIATION=auto claude
```

Skip this if your session uses channels, the MCP servers that push messages into a session, since `auto` can stop channel messages.